**Leaving some files out of one approval rule**

When a Claude Approvals rule should match a broad set of changed files apart from one folder, list the broad pattern under `paths` and add the folder with a leading `!` in double quotes. Only that one rule loses the files, and the rest of the policy file is unaffected. A list made up entirely of exclusions isn't allowed: one pattern or more has to be written without `!`. Below, `src/**` is that pattern, and the second item removes the generated folder.

```yaml
# in .claude/approvals.yml, on a rule
    paths: ["src/**", "!src/generated/**"]
```